A growing catering business has hired Priya to set up workforce planning. Her Pigment workspace has nothing for it yet, so she is starting from a blank page, and the job clearly involves several stages of modeling rather than one quick fix.

For work of that size, the Pigment plugin in the Claude marketplace offers building-a-full-application. The plugin labels it a planning skill, in contrast to its execution skills such as aggregating-view-data and auditing-a-pigment-application.

It applies in two cases: when building a complete Pigment application from scratch, or when a request spans multiple modeling phases. Either condition is enough. Priya's project meets both, since no application exists yet and her request covers more than one modeling phase.